# Worked example: a Linux flash fails with "Permission denied" in m5-onboard

A user on Ubuntu plugs in an M5Stack Cardputer-Adv and starts provisioning it with the m5-onboard skill from the cwc-makers plugin. The skill's `detect.py` script, which discovers serial ports, finds the board at `/dev/ttyACM0`. That is the Linux name for a native-USB device, while a board behind a UART bridge would show up as `/dev/ttyUSB0`. On macOS the equivalents are `/dev/cu.usbmodem1101` for native USB and `/dev/cu.usbserial-XXXX` for a CH9102 bridge. Windows would show `COM3`, `COM4` or similar, listed under Device Manager → Ports.

Detection succeeds, but the flash step ends with `Permission denied`. The same problem can also appear as `Could not open port`.

**Diagnosis.** The skill advises checking permissions before blaming hardware. Most distros allow access to `/dev/ttyACM*` and `/dev/ttyUSB*` without sudo only to members of a particular group. According to the skill, that group is `dialout` on Debian, Ubuntu and Arch and `uucp` on Fedora. A port that is found but cannot be opened for flashing matches this symptom.

**Lasting fix.** The user joins the group once:

```bash
sudo usermod -aG dialout $USER
# log out / log back in — group change only takes effect for new sessions
```

Retrying straight away in the same session would not help, since the new membership applies only to new sessions. After logging out and back in, the user runs the onboarding again.

**One-off alternative.** Running the orchestrator script as `sudo python3 scripts/onboard.py ...` also works for a single run. The skill calls group membership "strictly better", because pyserial, the serial library that the scripts use, opens the port cleanly in user mode from then on.